**Q: New to this. How can I tell whether my Claude Managed Agents session is actually pulling anything from the prompt cache?**

Look at `cache_read_input_tokens` inside the session's `usage` object, which carries cumulative token usage for the session. The field gives the total number of tokens read from the prompt cache, as an optional 64-bit integer. A value above zero means the session has read cached tokens.

```json
"usage": {
  "cache_read_input_tokens": 0
}
```

It sits next to `cache_creation`, which counts the tokens used to create cache entries. If you convert the read count to money, note that the price of a cache read differs by model, so no single rate applies to all of them. Managed Agents sessions are in beta and use the header `anthropic-beta: managed-agents-2026-04-01`.